**Which event shows that the server closed a tool call**

When a script's call is closed by the server in Claude Managed Agents with async tools (beta header `managed-agents-2026-04-01`), the close appears as an error result that the server writes itself. A closed built-in tool call gets an `agent.tool_result` event, a closed MCP tool call gets `agent.mcp_tool_result`, and a closed call to one of the agent's custom tools gets `user.custom_tool_result`. All three have `is_error` equal to `true`; the same flag is named `IsError` in C# and Go and `isError` in Java and PHP.